Dmitri passes Claude's entire reply to his database, and it fails because the reply opens with several lines of reasoning before the query itself.

The Claude Cookbook's Text to SQL guide (September 23, 2024) cuts the query out first. Its prompt asks Claude (`claude-sonnet-5-5`, called through the Anthropic Python SDK) to reason within `<thought_process>` tags and then to place the query within `<sql>` tags, so plain string splitting isolates it:

```python
result = generate_sql(prompt)
sql = result.split("<sql>")[1].split("</sql>")[0].strip()
query_result = run_sql(sql)
```

Here `generate_sql` is the guide's helper that sends the prompt to Claude and returns the response text, and `run_sql` is its helper that executes a query on the test SQLite database. The first split keeps everything after `<sql>`, the second keeps everything before `</sql>`, and `strip()` removes surrounding whitespace. The line depends on the response containing those tags.